To get a new session on the most recent version of an agent in Claude Managed Agents (beta), supply the agent's ID as a string. Agents carry versions, and the string form selects the latest one. An environment ID is the other required input, since a session is an agent instance inside an environment. Given an existing `agent` and `environment`, the Python SDK call is `client.beta.sessions.create`:

```python
session = client.beta.sessions.create(
    agent=agent.id,
    environment_id=environment.id,
)
```